A grant writing assistant on `claude-fable-5-1` keeps losing its earlier reasoning in long sessions. Its Claude API responses, requested with the beta header `thinking-binding-controls-2026-08-01`, show `input_transformations` entries with reason `prefix_binding_mismatch`, and the developer doesn't know where to start looking.

That reason means the content before a thinking block differs from what the block recorded, so the first entry's `path` bounds the search. Compare the request's `system`, `tools`, and `messages` up to that `path` with the conversation as it stood when the block was produced. When every block is listed, begin with `system` and `tools`.

If no request logs exist, send the request again with `thinking.block_binding.prefix_mismatch_behavior` set to `"error"`, keeping the header and adaptive thinking. The 400 error may include a sentence saying what differs. It isn't always there, and its wording can change, so read it without matching on it in code.